Agent Skills give a general-purpose Claude agent the domain-specific expertise of a specialist. Each Skill is a reusable, filesystem-based resource that supplies workflows, context and best practices for its domain. Skills are also composable: when a task is complex and runs over multiple steps, several of them can be combined so that their capabilities work together on it.